**Q: How do I tell whether user profiles apply to us at all? Right now Claude is only used by our own company, through the Claude API.**

Ask who the requests are for. When your own company is the only one using Claude, you don't need user profiles. The feature serves organizations with end customers, meaning customers who reach Claude through your product or platform, whose requests arrive under your organization. Revisit the question if that starts to describe you, for instance if you launch a support chatbot for your app's users or begin reselling API access to developers. In those setups, user profiles let Anthropic tell each end customer's traffic apart.